**Sealed Safety Data storage and Safety Case and Transcript storage**

**Sealed Safety Data storage** and **Safety Case and Transcript storage** are two Claude Console settings where a workspace in Enterprise Frontier Safeguards (EFS, currently in beta) can name a customer-owned Amazon S3 bucket. During a move to a new bucket, the first setting always gets the new bucket. The second gets it as well whenever it currently uses the old bucket. Make both selections, then save the workspace, and repeat for each workspace that uses the old bucket.